**When does the clearing actually happen with Claude's context editing? And which requests do its data terms cover?**

Context edits are applied in real time. That holds for both server-side strategies, tool use clearing (`clear_tool_uses_20250919`) and thinking clearing (`clear_thinking_20251015`), which the API applies before the prompt reaches Claude.

The data handling terms apply to `/v1/messages` requests that use `context_management`. For those requests, context editing is eligible for zero data retention (ZDR), with restrictions applying to Covered Models, and it is not HIPAA eligible. The feature is in beta on every model and needs the beta header `context-management-2025-06-27`.